A `claude mcp remove` or `claude mcp add --scope project` command that hung silently, or consumed memory until the process was killed, had a known cause on Claude Code versions earlier than v2.1.257. The endless wait came from a FIFO, meaning a named pipe, and the memory growth came from a symlink pointing at a device file like `/dev/zero`. In both cases the offending entry sat at `.mcp.json` in the current directory, and v2.1.257 and later refuse to read it.